**Worked example: three items under the inventory-planner rules**

This hypothetical case applies the rules of the inventory-planner skill, from Anthropic's small-business plugin, to a shop reviewing three items. The figures are illustrative.

**Item A has stock on the way.** Suppose the sizing calls for 140 units, 40 are already inbound, and each costs $8. The skill bars sizing a reorder without subtracting inbound stock, so the recommendation is 100 units. It also bars reporting units without dollars, because the owner thinks in cash, so the line shows $800. Velocity (units sold per day), days of cover and lead time appear beside the quantity and cost. The skill reasons that an owner who sees this working approves in a minute, while one who cannot see it rebuilds everything by hand.

**Item B was out of stock for ten days.** Those days show no sales, but the skill calls this suppressed demand. Counting it as zero demand would bias everything downstream, so Claude is told not to.

**Item C was in stock and sold nothing in 28 days.** It is a zero-velocity item, and Claude must not recommend reordering it. In the skill's words, "No sales means stop buying, not buy more."

**The close.** Claude ends with one line giving the total buy and the items about to run out. If the owner wants purchase orders drafted and sent end to end, it offers "reorder" (`/restock`). It may add up to two more offers, such as "cash forecast" (`cash-flow-snapshot`) or "pay the bills" (`/pay-the-bills`), for three at most, leaving out any the owner already declined that session.